A reviewer paging through an eval of a Claude app in the claude-api skill's full viewer (`build-report.mjs`) meets four display styles, each collapsible through a Hide/Show toggle. Content in a `<pre>` block comes from a `json` or `text` attachment. A document in the browser's own PDF viewer comes from `pdf`. A scrollable, sandboxed iframe signals `html`, and a picture placed inline signals `image` or `svg`. The value that selects the style is the attachment's `kind`.